The Salesforce in Claude plugin is a pairing of two things. One is the Salesforce MCP Server. The other is a set of prebuilt skills, made for four kinds of team: sales, marketing, revenue and B2B (business-to-business) commerce. The plugin is listed in the Claude marketplace.